**Personal helpers left behind in the home folder**

Yusuf, a freelance web developer, has built up custom helpers in his home directory over many client jobs. In a Claude Code cloud session on a client's repository, none of them showed up.

Cloud sessions start from a fresh clone of the repo, and user-level configuration lives on his machine. These items don't carry over:

- `~/.claude/CLAUDE.md`
- `~/.claude/skills/`, `~/.claude/agents/` and `~/.claude/commands/`
- Plugins enabled only through the user-scoped `enabledPlugins` in `~/.claude/settings.json`

For skills, agents and commands, Yusuf commits them to the repository's `.claude/` directory, which is part of the clone. A cloud thread in a project can still skip them. Skills have a second route: cloud sessions automatically load the skills he enables on claude.ai.